No extra setup is needed for an observability platform to recognize Claude spans, on one condition: the platform has to support the conventions that those spans follow. The spans, which are individual steps in a trace like a tool use or a model request, come from the Anthropic SDK and the Claude API. The attributes they carry are drawn from the GenAI semantic conventions of OpenTelemetry.